A marketing email generator keeps its own tally of tokens spent on `speed: "fast"` requests, trying to estimate how close it is to being throttled. The tally is only an estimate.

The Claude API reports the status directly. Fast mode, which that setting enables, has a dedicated rate limit, and responses describe it in six headers:

| Header | Meaning |
| --- | --- |
| `anthropic-fast-input-tokens-limit` | Maximum input tokens per minute |
| `anthropic-fast-input-tokens-remaining` | Input tokens left |
| `anthropic-fast-input-tokens-reset` | Time the input token limit resets |
| `anthropic-fast-output-tokens-limit` | Maximum output tokens per minute |
| `anthropic-fast-output-tokens-remaining` | Output tokens left |
| `anthropic-fast-output-tokens-reset` | Time the output token limit resets |

All six values refer to fast mode tokens. The generator can pace its sending from these headers. For a look without writing code, the Rate limits page in the Claude Console shows the fast mode rate limits.